**If I send a patch to anthropics/anthropic-sdk-java, what license does my code end up under?**

Your contribution falls under the Apache License, Version 2.0. The repository's CONTRIBUTING.md ties this to the act of contributing: "By contributing to this repository, you agree that your contributions are licensed under the Apache License, Version 2.0". It points to the repository's `LICENSE` file for the license itself. Anyone who contributes to the Anthropic SDK for Java therefore agrees to Apache 2.0 licensing for what they submit, and `LICENSE` is the file to read beforehand.